# Briefing: Which Scope Each Zoom MCP Tool Needs

Tools on the Zoom MCP server depend on MCP-specific granular scopes, the OAuth permissions added to a Zoom app. The mapping below comes from the OAuth setup guide in the partner-built Zoom plugin for Claude, whose instruction is to add the scopes required by the tools you want to use.

**Search and meetings.** Semantic MCP search needs `ai_companion:read:search`, a scope that Zoom labels as searching across Zoom Meeting, Zoom Chat and Zoom Doc. The `search_meetings` tool needs `meeting:read:search`, and `get_meeting_assets` needs `meeting:read:assets`.

**Recordings.** Two scopes apply. Listing through `recordings_list` requires `cloud_recording:read:list_user_recordings`, while `get_recording_resource` requires `cloud_recording:read:content`.

**Zoom Docs.** Creating a file with `create_file_with_content` depends on `docs:write:import`. Reading a file in Markdown with `get_file_content` depends on `docs:read:export`.

**Main connector.** Those three groups add up to seven scopes. The plugin's minimum recommendation for the main Zoom MCP connector is to put all seven on the same app, a General app using user-level OAuth.

**Dedicated Docs connector.** Here each Docs scope is added according to need: the import scope for creation and the export scope for retrieval. The resulting token goes into its own environment variable:

```bash
export ZOOM_DOCS_MCP_ACCESS_TOKEN="YOUR_DOCS_ACCESS_TOKEN"
```

**Whiteboard.** Zoom Whiteboard MCP uses a separate scope set, documented in the plugin's whiteboard skill.